Prompt guidance is the follow-up tool for adaptive thinking, Claude's per-request determination of whether and how long to reason on Claude Platform. It comes in when the selected effort level still yields too little or too much thinking. Where the line goes decides its reach. In the system prompt it affects every turn. At the end of a user message it affects that single turn, and the cached prompt is left unchanged.